**`"speed": "fast"` inside the `model` object**

`"speed": "fast"` runs a Claude Managed Agents (beta) agent in fast mode, at premium prices, on a model that supports it. When you update the agent to a new model, put it in the `model` object next to the new ID and every other setting you chose. Leaving it out gives `"standard"`. Prompt changes and advisor changes (the advisor is a second model that the agent consults) go in the same update. In this Python SDK example, `agent` is the retrieved agent and `new_model_id` names a model that supports fast mode:

```python
client.beta.agents.update(
    agent.id,
    version=agent.version,
    model={"id": new_model_id, "effort": "medium", "speed": "fast"},
)
```